**Q: Just checking: if only Orion returned an account's titling, the estate brief won't call that verified, correct?**

Correct. The estate-and-tax-brief skill in Anthropic's Claude for Financial Advisors plugin holds that two systems agreeing about an account is a cross-check, while one system standing in for another is not. Where only one system reported, Claude is told to put that system's name beside the value in the account's "Actual titling / beneficiary" cell and not to present the value as confirmed. In your case the cell would show the titling along with Orion Connect's name, so the reader can see which system it came from.